The rate reviewer is an agent at the health insurer Curative that runs on Claude Sonnet and checks pricing requests from Gwen, the company's provider-contracting agent. Whenever Gwen wants to go above its standard rate template, it writes out its reasons, and the reviewer decides whether the rate makes sense. About two-thirds of Gwen's requests are cleared this way, and anything non-standard goes to CEO Fred Turner for approval. In Turner's words, "Having a second agent review rates worked better than just giving Gwen more authority."